Keeping a product's intelligence ceiling intact while cutting Claude API spend depends on the order of changes. Levers that reduce capability, namely lowering effort or choosing a smaller model, belong at the end. Before them sit the levers that trim inputs, agent-loop context and outputs, which are harmless to quality unless pushed too far. At the very start, permanently enabled, is the one that merely reprices tokens already being sent: prompt caching.